**Interview questions for an engineer who maintains Claude tool-use agents**

These questions test knowledge of extended thinking, the Claude API setting that turns on thinking with a fixed `budget_tokens` value. Each comes with what a strong answer contains.

**1. Your loop stores only the tool call from Claude's reply and sends that back with the tool result. What happens?**
The candidate should say that nothing fails visibly. The assistant turn no longer opens with its thinking block, so the API handles the request with thinking off and the response contains no thinking block. The correction is to return the whole assistant turn, starting with that block.

**2. Can you require a particular tool while extended thinking is on?**
No. Setting `tool_choice` to a named tool or to `any` yields a 400 `invalid_request_error`: `Thinking may not be enabled when tool_choice forces tool use.` Listen for both valid alternatives, `auto` and `none`.

**3. You send the `interleaved-thinking-2025-05-14` beta, which lets Claude think after tool results on models where interleaving works. How large can the budget be?**
It can reach the model's context window size and no more. A bigger value returns a 400 reading "`thinking.budget_tokens` should not exceed maximum possible tokens in the context window."

**4. A request comes back with the 400 below. Would a different budget fix it?**

```text
"thinking.type.enabled" is not supported for this model. Use "thinking.type.adaptive" and "output_config.effort" to control thinking behavior.
```

No value would. The model lacks extended thinking altogether, so the request must move from `budget_tokens` to adaptive thinking and effort.